# Design note: what to log for each Claude Messages API call

Our service wraps `POST /v1/messages` on the Claude API and writes one log record per call. The field names below come from the beta API reference and its example response.

**Successful calls (200).** The record stores the `id`, which starts with `msg_`, along with `model`, `stop_reason` (such as `"end_turn"`), `stop_sequence` and `stop_details`. We skip `type` and `role`, which are `"message"` and `"assistant"`. The parser must also accept `content`, `container`, `context_management`, `diagnostics`, `incomplete_content` and `input_transformations` at the top level.

**Usage.** We store the whole `usage` object and index it in four groups:

- The token group takes `input_tokens`, `output_tokens` and `output_tokens_details.thinking_tokens`.
- The cache group takes `cache_read_input_tokens`, `cache_creation_input_tokens`, `cache_creation.ephemeral_5m_input_tokens` and `cache_creation.ephemeral_1h_input_tokens`.
- The server tool group takes `server_tool_use.web_search_requests` and `server_tool_use.web_fetch_requests`.
- The last group takes `service_tier`, `speed`, `inference_geo`, `fallback_credit` and `iterations`.

**Failed calls.** The HTTP status alone does not identify the error, so the record stores `error.details.error_code` from the body. Status 429 comes with `enforced_spend_limit_reached`, `ramp_limit_exceeded` and `schema_compilation_rate_limit_exceeded`, among other codes. Status 503 comes with `storage_not_ready`, `cmek_key_unreachable`, `authorization_check_unavailable` and `authorization_check_inconclusive`. Any method can also return the general HTTP errors.

**Streaming.** Those statuses apply only when the request is rejected before the stream starts. A later error arrives inside a stream whose status is already 200. In that case the record keeps `error.details.error_code` when it exists and `error.type` otherwise.